**I assumed one accuracy score on the final answers was enough for a RAG system. Does the Claude Cookbook example measure anything else?**

It measures two stages independently. The Claude Cookbook's "Retrieval augmented generation" (RAG) guide from July 2024 scores the retrieval pipeline with one Python function and the final answers with another.

```python
avg_precision, avg_recall, avg_mrr, f1, precisions, recalls, mrrs = evaluate_retrieval(
    retrieve_advanced, eval_data, level_three_db
)
e2e_accuracy, e2e_results = evaluate_end_to_end(answer_query_advanced, level_two_db, eval_data)
```

`evaluate_retrieval` returns average precision, average recall, average MRR (Mean Reciprocal Rank) and F1, followed by per-question lists of precisions, recalls and MRRs. `evaluate_end_to_end` returns one overall end-to-end accuracy and the per-question results. The evaluations can take a while, and a full run may hit rate limits depending on your usage tier. Consider skipping the full end-to-end evaluation to conserve tokens.